A developer may need the input size of a Claude API request with tools on a model for which no tool use system prompt figure is published. That prompt is the one the API includes automatically to enable tool use, and published sizes exist only for some models. An estimate of the request's input tokens, tools included, is still available whether or not the model has a listed figure. The feature that gives it is token counting.